**A coworker's MCP tunnel values file never mentions the tunnel domain, so I figured it's optional. Do I need to set it?**

That depends on the provisioning mode of Anthropic's Helm chart for MCP tunnels (research preview on Claude Platform, chart 2.1.0). When `setup.enabled` is false, which is manual provisioning, `gateway.config.tunnel_domain` is required. Use the domain from the tunnel's detail page in the Claude Console:

```yaml
setup:
  enabled: false

gateway:
  config:
    tunnel_domain: YOUR_TUNNEL_DOMAIN_HERE
```

When `setup.enabled` is true, which is the programmatic-access path, the chart takes the domain from the Secret and injects it as a `-tunnel-domain` flag. A values file for that mode can therefore omit the key.